"Internal APIs are behind https://gateway.example.com. Call GET /list-services there to see what is available." That line, whose address is a placeholder, is how the README of anthropics/claude-tag-wif-gateway-sample suggests telling Claude that a gateway exists. It belongs in the custom instructions of the scope covering the channels that need the gateway. The same scope must also have an Access bundle attached that contains the gateway. Both steps are needed before Claude uses it, because registration is all that results from passing the Claude Tag connection check.